# Triage of Inbound Demand Letters in the Litigation Counsel Plugin

A demand letter tells a company what another party wants from it and what that party threatens to do if it does not comply. The demand-received skill, part of the litigation-legal (Litigation Counsel) plugin in Anthropic's claude-for-legal GitHub repository, describes such letters as the bread and butter of an in-house litigation practice. Its working premise is that only a small fraction need escalation, while most can be dealt with through a structured response or a holding letter, which is a short acknowledgment that buys time to investigate. The failure mode, in the skill's view, is treating every letter alike.

Triage is the skill's answer to that failure. It extracts fields from the letter, cross-checks them against the company's portfolio of matters, assesses merit, and presents response options with a recommendation. When escalation is warranted, it hands off to one of two other skills, `matter-intake` or `demand-intake`.

Letters are first separated by kind. The skill sorts each demand into one of six types: payment, breach/cure, cease-and-desist (C&D), preservation, settlement, or other. It also notes whether the letter arrived by certified delivery, email or courier, because the method of delivery matters when deadlines are calculated.

They are then separated by strength. The merit assessment ends in a rating on a four-level scale:

1. substantial merit
2. debatable
3. weak
4. frivolous

The skill instructs Claude to be blunt in giving this rating, and it states the reason directly: "The user is triaging, not writing the brief."